**I'm nervous about adding a workspace for Enterprise Frontier Safeguards. Production runs on keys we issued a while ago. Will creating it invalidate those keys or change our current workspaces?**

It won't. On Claude Platform, adding a workspace leaves the workspaces you already have unchanged, and their Developer API keys remain as they were.

That makes a new workspace a practical way to adopt Enterprise Frontier Safeguards (EFS), the beta Zero Data Retention offering for eligible organizations using Claude's most capable models, for a portion of your traffic. EFS covers every request in a workspace once it takes effect there, so it is the dedicated workspace that confines it. A request's workspace is set by the Developer API key or workspace ID it carries, which means production requests sent with the older keys continue to use their original workspaces.